**Did our PHP and Rust ports forget a field?**

*We translated a Ruby call to Claude into PHP and Rust. The original has `type: "json_schema"` under `format`, and neither port does. Surely that's a bug?*

It isn't. With structured outputs, the schema goes in `output_config.format`, and each Claude SDK builds that part in its own way. A raw-schema request in Ruby uses plain hashes, so you write the `type` field by hand:

```ruby
output_config: { format: { type: "json_schema", schema: schema } }
```

PHP has a format class that you can call with the schema alone:

```php
JSONOutputFormat::with(schema: $schema)
```

The same goes for Rust:

```rust
JsonOutputFormat::new(schema)
```

In each snippet, the schema variable holds your raw JSON schema. Keep `type: "json_schema"` in the Ruby code, and leave the two ports as they are.